A Go program that needs to look up, change, list, remove or sign out the users of an organization can do all five through one beta service in the Anthropic Go SDK. The requests share the path prefix `/v1/organizations/users`, and the matching methods are `Get`, `Update`, `List`, `Remove` and `SignOut`. They belong to `client.Beta.Organization.Users`. Creating a user is not among the operations, because this service lacks a `New` method.

```go
// ctx is a context.Context, userID is a string
user, err := client.Beta.Organization.Users.Get(ctx, userID)
removed, err := client.Beta.Organization.Users.Remove(ctx, userID)
```